# Meeting SDK Bot Versus RTMS Bot

The Meeting SDK Bot (Linux) guide in the Zoom plugin, found in the partner-built area of anthropics/knowledge-work-plugins, sets two kinds of Zoom meeting bot side by side. A Meeting SDK bot enters the meeting as a real participant. An RTMS bot is an invisible, read-only service. The guide's comparison is as follows.

| Aspect | Meeting SDK bot | RTMS bot |
|---|---|---|
| Visibility | Visible participant | Invisible (read-only service) |
| Authentication | JWT + OBF token | REST API trigger + webhook |
| Join dependency | Owner must be present | No dependency on participants |
| Retry logic | Required (owner presence) | Not applicable (webhook-based) |
| Media access | Raw audio/video/share via SDK | Audio/video/text/share/chat via WebSocket |
| Recording control | Full (local, cloud, raw) | None (read-only) |
| Interaction | Can send chat, reactions | Cannot interact |
| Resource usage | Higher (full SDK) | Lower (WebSocket only) |
| Use case | Interactive bots, recording, moderation | Passive transcription, analytics |

Several rows are linked. The OBF token lets a Meeting SDK bot join "on behalf of" a user, called the owner, and the join succeeds only while that owner is in the meeting. Retry logic is therefore mandatory for this bot type, whereas a webhook-driven RTMS bot has no participant to wait for.

Capability and cost also move together. Running the full SDK consumes more resources, and in return the Meeting SDK bot can record locally, in the cloud or as raw media, and can post chat messages and reactions. An RTMS bot needs only a WebSocket and receives text and chat alongside audio, video and share, but it can neither control recording nor interact with the meeting.